`inferenceGatewayApiKey`, shown in the app as Gateway API key, is a string key in the managed configuration of Claude Desktop on 3P. It has been supported since version 1.2581.0 and holds the API key for the inference gateway that the deployment has configured. The key is not available in the Admin Console.